Pre-upgrade configuration files are mandatory in a self-hosted Claude Managed Agents rollback, because a setting from a later release keeps the old server from starting. They can also restore access that you later withdrew, so repeat four kinds of change in them. Replace `auth.issuers` (the sign-in issuers) with its current value. Remove any access that the new files don't allow, such as a group's role or an allowed host. Update credentials replaced during or after the upgrade. Turn on the egress gateway if you turned it on after the upgrade.